**Create a plugin and Upload plugin: adding skills on 3P**

**Create a plugin** and **Upload plugin** are the items in the **Add** menu of the **Plugins** page that users choose to add skills in Claude Desktop 19.39161.1 or later on third-party (3P). The menu has no separate items for skills, so these plugin-named entries serve that purpose. Unless an administrator restricts it, users can create skills, upload skills, or ask Claude to save one.